`managed-agents-2026-04-01` is the beta header for workflow runs, the executions of agent-written multi-agent programs in Claude Managed Agents. The feature is in beta on three platforms: the Claude API, Claude Platform on AWS, and Claude Models on Google Cloud (Anthropic managed). It is not eligible for zero data retention (ZDR), except for self-hosted Managed Agents under Legacy ZDR. Sessions are stateful resources, so their transcripts persist until you delete them.